The types in `@anthropic-ai/sdk`, Anthropic's TypeScript SDK, cover the documented Claude API, yet the library remains usable for endpoints outside it. You name the path yourself, supply `body` and `query` values as needed, and the client's options, such as its retry behavior, still apply. The methods for this are named after HTTP verbs, for example `client.get` and `client.post`.

```typescript
const client = new Anthropic();

await client.post("/some/path", {
  query: { some_query_arg: "bar" },
  body: { some_prop: "foo" }
});
```